**How to build and refine a weekly priorities tracker as a custom artifact in Claude**

A custom artifact is an interactive page that Claude builds from scratch for your request. These steps produce a tracker that keeps its entries. Saving entries requires a paid plan.

1. **State the purpose and the obstacle.** In any Claude conversation, say what the tracker is for and what blocks you now, for example that priorities are scattered across several places.
2. **Answer Claude's questions.** Claude often asks first who will use the page and what it needs to show. If no questions come, ask Claude to interview you.
3. **Request the build.** When the idea is clear, write "Build this as an artifact."
4. **Tell Claude what to keep.** Name the entries the tracker should save. Saved entries are still there the next time anyone opens the artifact, even after Claude changes it. Each artifact has a storage limit, which the Help Center lists.
5. **Adjust the whole page in the conversation.** A request such as "Group the priorities by owner instead of by day" affects the entire artifact, so it belongs in the conversation.
6. **Adjust one part with a comment.** Click Comment, click the spot you mean, write the request, and leave Send to Claude checked.
7. **Make a copy before a large revision.** Open the artifact's title menu and choose Duplicate. With two versions in hand, you can compare them or go back to the earlier one.